**Tool search is server-side, so Anthropic executes whatever tool it finds too, correct?**

Not correct. The tool search tool handles discovery only, and your application still runs the discovered tool.

Suppose you send `claude-opus-5-6` the question "What is the weather in San Francisco?" with `tool_search_tool_regex_20251119` and two deferred tools, `get_weather` and `search_files` (deferred meaning marked `defer_loading: true`, so they load only once found). Claude searches the catalog, discovers `get_weather` and calls it. The response then ends with `stop_reason: "tool_use"`. No weather has been fetched yet. Your code executes `get_weather` and sends the output back to the Claude API as a `tool_result`.